**Q: I've built on the Claude API for a while and know that tiers control the rate limit. Do they affect how much we can spend in a month too, or is that handled separately?**

They affect both. A Claude API organization's usage tier, its level from Tier 1 to Tier 4, sets two things: the rate limit and the monthly spend limit. The spend limit grows as the organization progresses through the tiers, so a higher tier comes with a larger monthly ceiling on spending. Because the tier rises automatically when the organization reaches certain thresholds while using the API, the monthly spend limit rises along with it. Your organization's present tier is listed at Settings > Limits.